After a successful trial on Amazon Bedrock, the developer of a car-wash franchise's staff handbook bot copies her model string, `global.anthropic.claude-sonnet-5-6`, into the settings for a franchisee who uses Microsoft Foundry. That string is the wrong one there. The prefixed ID for Claude Sonnet 5.6 belongs to Amazon Bedrock (bedrock-runtime) alone.

Claude Sonnet 5.6 is offered on six platforms, and five of them share the plain ID:

| Platform | Model ID |
| :-- | :-- |
| Amazon Bedrock (bedrock-runtime) | `global.anthropic.claude-sonnet-5-6` |
| Microsoft Foundry | `claude-sonnet-5-6` |
| Claude API | `claude-sonnet-5-6` |
| Claude Platform on AWS | `claude-sonnet-5-6` |
| Claude Models on Google Cloud (Google managed) | `claude-sonnet-5-6` |
| Claude Models on Google Cloud (Anthropic managed) | `claude-sonnet-5-6` |

She sets the Foundry deployment to `claude-sonnet-5-6` and keeps the longer string as a Bedrock-only override. Claude Platform on AWS is a separate platform from Bedrock and takes the plain ID.